**An open data feed and a supplier's website**

Jonas coordinates deliveries for a nursery that ships plants. He wants the Slack assistant to call a public weather service that needs no key, and also to read pages on a supplier's website. With no key to paste, he can't see how to grant either.

Claude Tag (Claude in Slack channels, on Team and Enterprise plans) has a separate control for each, both under `claude.ai/admin-settings/claude-tag`.

For an API that has no credential, he opens a bundle's page and uses **Add > Domain** under **What's in it**. A bundle is a named set of connectors, repositories, domains, plugins, and instructions added to more than one place.

To let Claude open pages on a site in an Anthropic-hosted environment, he uses **Environment** on the **Advanced** tab of the **Slack** page, or of a workspace's or channel's page.